`granted_at` is a date-time field on the PluginShare objects returned by List Plugin Shares (`GET /v1/organizations/plugins/{plugin_id}/shares`) in the Claude Plugins API, available to Claude Enterprise organizations. It records when the share was given, for example `2026-03-14T09:26:53.589793Z`. There is one exception: a share whose role is later changed in claude.ai is re-granted, and the field then carries the time of that change.